**Q: Terse one. Python, Claude API, one tool call finished. Show me the full `messages` value for the request that hands back the output.**

It has three entries in Ring 1, the single-tool, single-turn step of the Claude tutorial "Build a tool-using agent". They are the user's original text, Claude's earlier response, and a user message carrying the `tool_result` block:

```python
messages=[
    {
        "role": "user",
        "content": "Schedule a 30-minute sync with alice@example.com and bob@example.com on Monday, March 30, 2026 at 10am.",
    },
    {"role": "assistant", "content": response.content},
    {
        "role": "user",
        "content": [
            {
                "type": "tool_result",
                "tool_use_id": tool_use.id,
                "content": json.dumps(result),
            }
        ],
    },
]
```

Here `response` is the first API response, `tool_use` is the tool call block found in its `content`, and `result` is what your tool returned.